**Q: I'm brand new to trials and the regulatory acronyms are losing me. What do IND, IDE, PMA and the rest mean in the clinical trial protocol skill?**

Anthropic's clinical trial protocol skill, found in its life-sciences GitHub repository, spells these out in the example abbreviation list for Step 4. IND means Investigational New Drug, and IDE means Investigational Device Exemption. PMA is Premarket Approval, while IFU is Instructions for Use.

For conduct and oversight, GCP is Good Clinical Practice, ICH is International Council for Harmonisation, IRB is Institutional Review Board, and ICF is Informed Consent Form. CFR, which shows up in citations such as 21 CFR Part 50, stands for Code of Federal Regulations. The list is an example, and each protocol gets its own complete version.